An internal auditor at a wealth manager is tracing what happens to a client's onboarding packet once an agent opens it. She wants to know what the component that reads the packet is allowed to do and what it passes on.

In the KYC Screener managed-agent template, from Anthropic's `anthropics/financial-services` repository, that component is `doc-reader`. The template treats onboarding documents as untrusted, and `doc-reader` is the one tier of three that touches them. Its permissions are narrow: it has the `Read` and `Grep` tools only, and it has no connectors.

Its output is constrained as well. `doc-reader` returns JSON that is length-capped and schema-validated, meaning that the result has a size limit and is checked against a defined structure. The other two tiers, `rules-engine` / Orchestrator and `escalator`, do not touch the untrusted documents, so the auditor can record `doc-reader` as the single point of contact.